**Q: My company's survey card appeared in Claude. How long does it take, and if I close it now will it come back later?**

Expect about 90 seconds, with the questions presented one at a time. Don't close the card if you mean to respond, though. Dismissing it counts as declining the survey, and a given survey is shown to each user only once. These surveys are created by your organization's admins to learn how people use Claude. The feature is in beta for Enterprise plans, and organizations with customer-managed encryption keys (CMEK) can't use it during the beta.